**Q: I'm nervous about letting an assistant email prospects. If I use the outreach-composer skill in Anthropic's Small Business plugin, does it show me the emails first, or am I wrong to assume that?**

Your assumption is right. The outreach-composer skill, kept in the GitHub repository anthropics/knowledge-work-plugins, has an output template that instructs Claude to present the outreach sequence (the series of messages planned for a prospect) for your approval before anything queues.

The template also shapes what you review. It assumes that a business owner reads message one closely and skims the rest, and it tells Claude to structure the output for that reading habit. The first message therefore appears in full, while the later ones are condensed into a short table.